The CONTRIBUTING.md of anthropics/claude-desktop-buddy, Anthropic's example firmware for a desk pet that connects to Claude over BLE (Bluetooth Low Energy), tells developers to "Fork it and make it yours" and offers four ideas. A fork could swap the M5Stick board for a Pi Pico W, replace the ASCII pets with an e-ink panel, put the device in a 3D-printed shell, or rip out everything except `ble_bridge.cpp` and the JSON parser.